**SessionStart (Claude Code hook event)**

SessionStart is the hook event that executes when a Claude Code session begins. Anthropic's hook-development skill, in the plugin-dev toolkit, recommends it for loading context and setting the environment. The event has one special capability: its hook can persist environment variables by appending lines to the file named by `$CLAUDE_ENV_FILE`.

```bash
echo "export PROJECT_TYPE=nodejs" >> "$CLAUDE_ENV_FILE"
```

`$CLAUDE_ENV_FILE` is for SessionStart only. The skill points to `examples/load-context.sh` for a complete example.